**Q: What's the Claude mobile app actually called in the app stores? I want to be sure the account deletion steps I'm following match the app I have.**

It carries the same name in both stores: Claude by Anthropic. Claude for iOS is listed that way on the App Store, and Claude for Android is listed that way on Google Play. The account deletion steps do depend on the platform. On iOS you tap "Settings" and then "Profile" in the Account section. On Android you tap the menu button in the upper left corner, your initials in the lower left corner, and then "Profile." Deleting the account is permanent in either app.